**Q: A friend's startup covers nearly all its EFS customers with one user profile. We're also non-promptable, but we reach Claude through a cloud provider. Can I just copy their setup this afternoon?**

Hold off on creating any user profiles. Two Enterprise Frontier Safeguards (EFS) allowances for non-promptable offerings are stated for Claude Platform: serving all of the offering's end customers (your own customers), and covering them with one shared user profile marked as non-promptable. Even there, end customers who store their own safety data and review their own Safety Cases must be eligible and need separate profiles.

For a non-promptable offering on a cloud platform, and that includes Claude Platform on AWS, ask your account team which requirements apply. Have that conversation before you create any user profiles, since your friend's arrangement may not match what your platform requires.